The citations feature of the Claude API, which returns the passages that support each claim in Claude's answer, accepts three document types: plain text, PDF, and custom content. A document can reach the Messages API in either of two ways. It can travel directly in the message as base64 data, as text, or as a URL. Alternatively, it can be uploaded through the Files API and then referenced by its `file_id`.